Google Cloud credentials, rather than an API key, are the way to authenticate when creating user profiles for end customers on one of the Google Cloud offerings of Claude. The profiles live in your organization on that same platform, and you reach it through the organization-level base URL or the latest release of the platform's own SDK client. This describes Claude Models on Google Cloud (Anthropic managed), which is distinct from the Google managed offering.